Claude Code is Anthropic's product for building software with Claude. It covers four activities: planning, writing, debugging, and shipping code. A developer uses it wherever they code. It differs from Claude Platform, which is for building Claude into one's own products through the API, Claude Console, and MCP. Claude Academy offers learning material on both.